**Q: I sent `browser_state` but no tab footer appeared. Bug?**

Probably not. The browser use tool (`browser_toolset_20260801`) has three situations where the API leaves out the `Tab Context` footer, the tab summary it normally appends to a result's text, even though your block is there:

1. The result answers a `zoom` call. These never get a footer.
2. The result contains no `text` block, as with a `screenshot` that returns only an image. The exception is a block reporting a download event: the API creates a text block for the download lines and the footer follows them.
3. `tabs` is empty and the call had no `tab_id`, which leaves no tab to name.

Check deduplication as well: tab state identical to what was already rendered isn't shown again.